**Briefing: what to establish before sweeping an eval across models**

*Context.* Anthropic's "Picking the Right Model" workshop uses the `eval-audit-and-sweep` skill to audit an eval and then sweep it, meaning run it across models and inference parameters. Its audit checklist, `references/audit.md`, includes checks that set expectations for what a sweep can show.

*Size.* Twenty to fifty realistic, fast-to-run examples are usually enough to start, since early on the differences of interest are large relative to noise. More tasks should be added as the product matures. Stable comparisons between closely matched systems call for more: the checklist names ~50+ cases per slice of interest as a reasonable target, with confidence intervals reported alongside the point estimate. A smaller set should be run with multiple trials per example and the spread reported.

*Transfer.* Synthetic toy tasks often fail to predict behaviour on messy real inputs, and the reverse also holds. Claude compares a handful of tasks with production traffic or the intended use case, then names any obvious divergence upfront so readers can judge how far results carry over.

*Shape.* A single-turn question-answering eval misses gains or regressions that surface only in long multi-turn or agentic settings. An agentic eval, for its part, does not isolate the quality of single-step reasoning.

*Headroom.* When all strong models already score ~95%+, the eval cannot tell the top ones apart and the sweep will differentiate mainly on cost, a useful result that is worth announcing beforehand. When all models score ~0%, nothing is learned about relative capability, and a task or grader bug is the cause more often than not.

*Baseline.* In classification-style evals, heavily skewed labels make a constant prediction look deceptively strong, so the majority-class baseline should be reported next to model scores.